Some claude.ai tool calls may reach a Claude Enterprise organization's AI security server only with the conversation's next `prompt` event, if one follows, because the calls and results stay in the conversation. Switching to a larger model, ending the chat, searching for other tools, supplying the local time and reading the user's past chats or saved memory are examples. So are suggesting research or web search, and listing, searching for or suggesting connectors, plugins or skills. Such calls might be missing from `tool_call` events in Inference hooks even with **Validate tool calls** on.